**Opening many HTTPS sites at once for Claude Science code**

Naming every site gets slow when sandboxed Claude Science code on a connected machine needs many of them. One request opens HTTPS sites for the whole chat, with a warning attached: any file the code can read could be sent to any site, and some of your organization's internal sites become reachable. The wording to give Claude is "allow any website". Where an admin limits the machine's sites or your organization's proxy is in use, request permitted sites individually.